A skeptical chief of staff is asked to trial an AI assistant inside the company's Slack. Before she agrees, she wants to know what convinced people at other startups that it was worth keeping.

"The Claude Tag guide for startups", published by Anthropic on November 13, 2026, reports one experience common to all of its interviews. Claude Tag is the product that teams use by adding @Claude to a Slack channel, and the guide's authors spoke with leaders at eight startups about it. According to the guide, everyone interviewed shared an "aha!" moment. It took one of two forms: they realized that a minutes-long Claude Tag conversation had replaced days of work, or that it had uncovered insights that would otherwise have remained hidden.

This is the guide's account of those interviewees. It gives the chief of staff two things to watch for during her trial.